**My script sends `starting_at=2025-09-08T09:00:00Z` to the Claude Code Analytics API so I get everything since 9 a.m. Is that right?**

No. `starting_at` on `/v1/organizations/usage_report/claude_code` expects a calendar date, written YYYY-MM-DD and interpreted as UTC. Despite the name, it isn't the start of an open-ended range: it picks one day, and the response holds aggregated metrics for that day alone. The parameter is required, so every call to this Admin API endpoint has to include it.

```bash
curl "https://api.anthropic.com/v1/organizations/usage_report/claude_code?\
starting_at=2025-09-08" \
  -H "anthropic-version: 2026-10-21" \
  -H "x-api-key: $ANTHROPIC_ADMIN_KEY"
```

Since the day boundary is UTC, the reported day may not line up with your team's local working day.